The developer who signs requests and the administrator who writes access rules for Claude Platform on AWS need the same identifier. SigV4 signing asks for a service name. IAM policies, which grant or deny specific API actions on specific workspaces in ordinary policy syntax, ask for a namespace in front of each action such as `CreateInference`. One value answers both: `aws-external-anthropic`, which yields action names like `aws-external-anthropic:CreateInference`.